Rafael is porting a legacy billing system with Claude Code and needs many modules in view at once. Trimming or summarizing the conversation doesn't help him, because he wants more room and not less history.

The fix is to choose a model with a 1 million token context window. The context window holds everything Claude knows about the session, including files it has read and its own responses. In Claude Code, these models support the 1M window:

- Fable models
- Sonnet 5 and later
- Haiku 5.5
- Opus 4.6 and later
- Sonnet 4.6

Availability depends on the plan, so Rafael should confirm that his plan includes extended context. Claude Code offers `[1m]` model variants that he can select. A session on such a model can still compact well before 1M.